**Does Claude squash images to make them fit?**

*Newbie question. When I send a big picture through the Claude API, does it get stretched into some fixed shape before the model looks at it?*

No, the proportions stay the same. An oversized image is shrunk to the largest size that preserves its aspect ratio while passing two tests together. One test is a maximum edge length that neither side may exceed. The other is a visual token budget, where the cost is `⌈width / 28⌉ × ⌈height / 28⌉`. Passing just one test is not enough, so whichever limit is stricter for your image sets the result. The limit values depend on the model's resolution tier: 1,568 px and 1,568 tokens on the standard tier, 2,576 px and 4,784 tokens on the high-resolution tier.